Going over a draft brief before a client lunch, senior partner Henrik notices two cells in the table of private holdings with words in them instead of numbers. He wonders why a reasonable estimate wasn't filled in.

The table came from the alts-brief skill in Anthropic's Claude for Financial Advisors plugin, which tells Claude never to fabricate commitment amounts, NAVs (net asset values), call or distribution history, fund names, or performance metrics. Missing data is marked in one of two ways, "not available" or "— pending [source]", and is never a guess. Henrik has a place to look next: the brief's **For the advisor** section asks about anything a "— pending [source]" cell is waiting for, and anything a "not available" cell could still take from the advisor or a document. Those questions are asked again in the chat.